A homework-planner app handles every failed token renewal identically: it logs the student out. Some of those logouts are unnecessary.

The app uses signing in with Claude (a Beta Service, subject to change) and renews with a refresh, a token request whose `grant_type` is `refresh_token`. Two refresh errors call for different responses.

| Error on a refresh | Meaning | Response |
| --- | --- | --- |
| `invalid_scope` | The refresh asked for a scope that the person didn't approve. | Leave out `scope`, or send only approved scopes. |
| `invalid_grant` | The refresh token has expired or is no longer valid. | Sign the person in again. |

If the planner recently added `email` to its refresh requests, students who never approved that scope get `invalid_scope`, and correcting the request is the fix. Of these two errors, only `invalid_grant` sends the student back to the login screen.